Everything worked for an e-learning quiz builder's agent until the operations lead tightened outbound network access. Now no session starts, though the agent definition is unchanged.

The environment in Claude Managed Agents (beta, header `managed-agents-2026-04-01`) is now `limited`. With a `limited` environment, session creation fails with a 400 error when the agent declares an MCP server whose host is missing from `allowed_hosts`. This agent declares the GitHub MCP server at `https://api.githubcopilot.com/mcp/`.

There are two ways out. Adding the host `api.githubcopilot.com` to `allowed_hosts` satisfies the check. That field is `allowedHosts` in Java and PHP and `AllowedHosts` in C# and Go. Alternatively, setting `allow_mcp_servers` to `true` in the environment's networking turns the check off. Its other spellings are `allowMcpServers` in Java, `allowMCPServers` in PHP, `AllowMcpServers` in C# and `AllowMCPServers` in Go.